Cleaning up an old HTTP client for a pharmacy-shelf restocking tool, a developer deletes a leftover early-access header from the calls that manage Claude's trace export. He needs a search-and-replace list for the code that parses the replies.

The calls go to the telemetry destinations API, which manages the OTLP endpoints that receive OpenTelemetry spans from the Claude API. Once a request omits `anthropic-beta: telemetry-destinations-2026-08-11`, four response fields have different names:

* `delivery_health.last_error` becomes `delivery_health.traces.last_error`.
* `delivery_health.last_success_at` becomes `delivery_health.traces.last_success_at`.
* `delivery_health.last_error_at` becomes `delivery_health.traces.last_error_at`.
* `id` in the response to a delete request becomes `telemetry_destination_id`.

The three health fields keep their last segment and move under `traces`. The `id` rename applies to the delete response, so a blanket replacement of `id` would go too far. Requests that still send the header continue to get the old names.